At a toy manufacturer, the packaging-copy plugin should be preinstalled for Designers, optional for Interns and hidden from everyone else, and the developer is about to keep a list of individual names. Claude Enterprise handles this with installation settings on organization-owned plugins: one organization-wide setting plus one for each role-based access control group. Through the Plugins API he sets `not_available` (hidden) for the organization, `auto_install` for Designers and `available` for Interns.

Members of no group holding a setting get the organization-wide value. Members of groups holding a setting get the most permissive of those groups' values instead, ranked `required`, `auto_install`, `available`, `not_available`, so a design intern in both groups gets `auto_install`. Deleting a group removes its settings from every plugin. If Interns is deleted, former members with no other group setting fall back to `not_available`.